# Questions and answers on the ip-legal `fto-triage` skill

`fto-triage` is a skill in the ip-legal plugin of Anthropic's claude-for-legal repository. It screens a product for potentially blocking patents ahead of patent counsel's review and is not a freedom-to-operate opinion.

**What does it record about each relevant patent?**
Claude is to capture the patent number, any differing application number, jurisdiction, title, assignee and inventors. Dates cover priority, issue and expiration, alongside maintenance fee or in-force status. Claim data means independent and dependent counts, the independent claims as issued, and relevant amendments from post-grant proceedings. History means IPRs, PGRs, reexaminations, litigation and PTAB outcomes, plus file wrapper highlights: prosecution disclaimers, narrowing amendments and statements about scope.

**When does the doctrine of equivalents come in?**
It comes only after literal infringement has been charted. For each element marked "no," Claude notes whether an equivalents read is plausible under insubstantial differences or function-way-result. The note is flagged for attorney judgment, since the triage does not adjudicate the common bars of prosecution history estoppel and claim vitiation.

**Does Claude decide what a claim term means?**
No, construction belongs to the attorney. If a narrow or broad reading would change the infringement result, Claude flags the term and records both readings. Induced, contributory and divided infringement are likewise only flagged for patent counsel.

**Does the method work outside the US?**
The skill says the US framework (all-elements rule, equivalents, prosecution history estoppel, §284/§289 damages) does not transfer. Germany has utility models (Gebrauchsmuster), the Schneidmesser/Kunststoffrohrteil questions for equivalents, and bifurcated validity and infringement proceedings. China has utility models (shiyong xinxing), CNIPA examination and different claim construction. Japan has utility models, JPO examination and a narrower equivalents doctrine. Europe has unified patent court (UPC) procedure as of 2023.